# Troubleshooting for contributors to the Claude Agent SDK for Python

The entries below apply to work in the anthropics/claude-agent-sdk-python repository.

## No lint checks run when I push

The repository's git hooks, scripts that git runs automatically, are probably not installed. Run `./scripts/initial-setup.sh`. It adds a pre-push hook that performs lint checks ahead of a push, matching what the CI (continuous integration) workflow does.

## I need to push now without running the pre-push hook

Use `git push --no-verify` to skip the hook temporarily.

## The local wheel build downloads the Claude Code CLI, but I already have it

The build script can use the existing CLI and leave out the download:

```bash
python scripts/build_wheel.py --skip-download
```

## I want the bundled CLI cleared away when the build ends

Pass `--clean`, which cleans up the bundled Claude Code CLI after building:

```bash
python scripts/build_wheel.py --clean
```

## A release ran, but main still shows the old version

The release workflow in `.github/workflows/publish.yml` puts its version updates on a release branch and opens a pull request (PR) to main. Main receives the new version information when someone reviews and merges that PR. Look for an open release PR containing an updated version in `pyproject.toml`, an updated `src/claude_agent_sdk/_version.py`, the bundled CLI version in `src/claude_agent_sdk/_cli_version.py`, and an automatically generated `CHANGELOG.md` entry. Review those four changes, then merge.